**Auto mode classifier and subagent spawns (Claude Code 2.1.178)**

Auto mode in Claude Code, Anthropic's agentic coding tool, uses a classifier to review actions. Version 2.1.178 improved it so that subagent spawns are evaluated by the classifier before launch. According to the changelog, the change closed a gap where a subagent could request a blocked action without review.